Whether a Claude API request can require a tool call depends on the model it names. A request that works on Claude Opus 5 or Claude Fable 5 with `tool_choice` type `any` or `tool` will fail with a 400 on Claude Opus 5.6 or Claude Fable 5.2, among others. Letting Claude decide (`auto`) and forbidding tools (`none`) keep working on the models that refuse forced tool use, because the restriction covers only the two forcing values.